Scores from an eval that relies on an agent's memory store mean little until you know that stored data really reaches the eval. To establish this for a Claude-powered app, put one value into the store and fetch it again, making sure the fetch follows the eval's own path and not some other route. The `/claude-api hillclimb` workflow requires this one-off wiring probe ahead of its first round of changes.